The `event.text_delta()` check goes inside the event loop when printing streamed text live with the Claude API Rust SDK. If the event carries a text delta (a newly generated piece of text), the block prints it with `print!` and flushes standard output. The `flush()` call needs `use std::io::Write;` in scope.

```rust
use std::io::Write;

while let Some(event) = stream.try_next().await? {
    if let Some(text) = event.text_delta() {
        print!("{text}");
        std::io::stdout().flush()?;
    }
}
```